Dana tracks AI spending for a small consultancy. The logs show a few lines of reasoning and a medium-length answer, yet the output count for the request is much higher than the visible words suggest. She suspects a logging bug.

The count is correct. With extended thinking on Claude Sonnet 5.5, `response.usage.output_tokens` (in the Anthropic Python SDK) covers the full thinking plus the final answer. Setting `"display": "summarized"` in the `thinking` parameter returns only a summary of that reasoning, so the summary's length does not reveal how many thinking tokens were used.

In one Claude Cookbook run at effort `"xhigh"`, the summary was 457 characters, while `output_tokens` was 1595, of which roughly 1077 went to thinking. Hiding the text does not help, because the default `"omitted"` display still bills thinking tokens. Dana should log `output_tokens`, and her team can steer thinking depth with `output_config={"effort": ...}`.